**A conversation about whose limit the Claude API token headers describe**

Two engineers, Priya and Tom, were comparing logs from services in the same Claude API organization.

**Tom:** We call the same model, yet our `anthropic-ratelimit-tokens-*` headers disagree. Is one log wrong?

**Priya:** Probably neither. Those three headers show the values of the most restrictive limit in effect at the time. If your workspace has gone over its per-minute token limit, you get that workspace's per-minute token values.

**Tom:** And if there is no workspace limit in play?

**Priya:** Then they report total tokens remaining, which is input tokens plus output tokens.

**Tom:** I don't know which workspace my service uses. I inherited the key.

**Priya:** Look at `anthropic-workspace-id` on any response. It holds the ID of the workspace your API key or access token resolved to, and that is where the request was counted.

**Tom:** Why would a workspace have a lower limit at all?

**Priya:** It is a guard against overuse. An organization can assign spend and rate limits to each workspace.

**Tom:** Could we set mine above the organization's figure and get more throughput?

**Priya:** No. Workspace limits can't raise the organization's limits.

**Tom:** Is it the same on every platform?

**Priya:** There are two exceptions. Claude Platform on AWS doesn't let you configure rate limits per workspace. And the default workspace can't take a spend limit on Claude Platform on AWS or on Claude Models on Google Cloud (Anthropic managed).